**A long task that comes back unfinished**

Mei is prototyping a competitor-analysis agent for a furniture retailer. On big jobs the reply returns without a conclusion, and her script marks the job as failed and restarts it from zero.

The job may not have failed. In the beta Claude Messages API (POST `/v1/messages`), `stop_reason: "pause_turn"` means the API paused a long-running turn. The way to continue is to send the response back as-is in another request, without rewriting or summarizing it.

In practice, Mei resends the request with the response's content at the end of `messages` in an `assistant` message. That request also either sends the resumption token, an opaque value in `stop_details.resumption` when its `type` is `"available"`, or disables `resumption`. Her script should treat `"pause_turn"` as a signal to continue the same turn and not as a reason to discard the work.